The Flutter Video Sessions use case in the partner-built Zoom plugin for Claude lists three situations in which it applies. The first is a need for full control over UI/UX, as opposed to using the Zoom Meeting UI. The second is building mobile session experiences for iOS or Android in Flutter. The third is a need for helper-driven features, with chat, share, recording and transcription given as the examples.